Before launch, the solo developer of a youth soccer league app wants to trial several Claude models on one chore: entering match scores into a regional federation's website, which has no API. She calls the Claude API directly from Python and needs to know which models to include.

The SDK's browser toolset suits the chore. It connects Claude to a browser driver she supplies. On the Claude API, the browser and computer use SDK toolsets are in beta through the Messages API for 14 models:

- Claude Fable 5.2, Claude Fable 5.1, Claude Fable 5
- Claude Mythos 5.2, Claude Mythos 5.1, Claude Mythos 5
- Claude Opus 5.6, Claude Opus 5.5, Claude Opus 5, Claude Opus 4.8
- Claude Sonnet 5.6, Claude Sonnet 5.5, Claude Sonnet 5
- Claude Haiku 5.5

For each trial she changes `model` in `client.beta.messages.tool_runner`, for example to `claude-sonnet-5-6` or `claude-haiku-5-5`. Some other platforms list fewer models.